Browser use with Claude is priced under standard tool use pricing, and its tool results consume tokens in two forms. Screenshot and zoom images are billed as image input. Text results returned to Claude also use tokens, and examples include accessibility trees, page text, and console or network entries. Other tools used alongside the browser use tool are costed separately: the computer use tool, the bash tool, the text editor tool and your own tools each have their own token costs.